**Every Claude API failure gets turned into one of Apple's `LanguageModelError` cases, correct?**

Only some do. Claude for Foundation Models, the beta Swift package for the Foundation Models framework on Apple's OS 27 betas, makes these mappings:

- HTTP 429 (rate limit) and HTTP 529 (overloaded) both become `.rateLimited`.
- Running past the configured timeout becomes `.timeout`.
- HTTP 413 (over the API's size limit), or an invalid request whose message includes the word `context`, becomes `.contextSizeExceeded`.

One gap catches people out: the usual error for a prompt that's too long isn't mapped to `.contextSizeExceeded`. It reaches your app as an error type that the package doesn't make public, so handle it in a general `catch` and read `localizedDescription` for the API's message.